Three parts of a genealogy website use Claude: a live family-tree chat on the Messages API, a research helper on Managed Agents, and a weekly job that summarizes scanned letters through batch processing. The developer wants cheaper second attempts after refusals in all three.

Only the live chat can get them. Fallback credit, a beta feature that bills a retry on another model as if the conversation had been there from the start, is available only on the Messages API. It works through a token that the refusal returns and the retry sends back.

Managed Agents don't offer fallback credit, so a refused turn there is handled as Anthropic's Refusals and fallback guidance describes. Batch processing is excluded in both directions: a batched refusal returns no token, and a batched request can't redeem one. A token from the chat therefore can't be spent in the weekly job.